An engineer sets Claude's model with a script against the Claude Tag API, then finds that a coworker has chosen a different one in claude.ai. Another team has seen no such conflict yet but wants setting changes routed through its Terraform configuration. Both teams, as Claude Enterprise organizations using this beta API, have the same answer available: an organization setting that refuses most manual changes in claude.ai and Slack, named Claude Tag read-only mode.